Years ago, Wen put an export line for the office proxy into `~/.profile` on her Linux workstation, and her terminal logins have worked ever since. Now she opens an SSH session to that workstation from Claude Desktop and sees `The connection from <host> to the API failed`. The export line is still in place, which puzzles her.

A Desktop SSH session can start without the proxy and CA variables set in these files on the remote machine:

* `/etc/profile`
* `~/.profile`
* `~/.bash_profile`
* `~/.zprofile`
* `~/.zshrc`

Copying the line to another file on that list would leave her with the same risk. On a Linux remote machine, the place for variables such as `HTTPS_PROXY` and `NODE_EXTRA_CA_CERTS` is the `env` block of `~/.claude/settings.json`. Wen adds them there and keeps the keys that the file already has.